**Single-shot `query()` and error results**

A single-shot `query()` call in the Claude Agent SDK does two things when it ends on an error result. It first yields the final result message, and it then raises an error that includes the failure text, such as `Reached maximum number of turns`. The raise is intentional. The underlying Claude Code process also exits with a nonzero code. Wrap the loop over `query()` in a try block if your code needs to continue afterwards.